**Code review: managed settings for laptops that use SSH sessions in the Claude desktop app**

The proposed `managed-settings.json`, to be added to employee laptops that already receive Claude Code managed settings:

```json
{
  "disableRemoteControl": true,
  "disableRemotePreviewScripts": "true"
}
```

**Comment on `disableRemoteControl`.** The value and the location are right. This Boolean defaults to `false`, and `true` makes Claude Code refuse `claude remote-control`, the `--remote-control` flag, auto-start, and the in-session toggle. Any settings file accepts the key, and managed settings are where it goes for per-device MDM enforcement.

**Comment on the deployment target.** The plan ships the file only to employees' computers, which leaves a gap. In a Desktop SSH session, Claude Code runs on the remote machine and reads that machine's settings, so those sessions can still connect to Remote Control. The laptop's copy of the key does not reach them.

**Blocking comment on `disableRemotePreviewScripts`.** The value is the string `"true"`. The Claude desktop app acts only on the JSON Boolean `true` and ignores every other value. A non-Boolean, whether this string or the number `1`, also logs a warning. As written, the line turns nothing off. The corrected file:

```json
{
  "disableRemoteControl": true,
  "disableRemotePreviewScripts": true
}
```

**Comment on what to tell users.** Once fixed, this managed-only key changes how HTML files open in SSH and WSL sessions. Previews in the Browser pane stop running scripts (Claude Desktop v5.1231.0 or later), and the **Files** pane opens those sessions' HTML files as code (v7.37095.0 or later). External browsing in the Browser pane is unaffected.